# Review of a proposal: "Cut the coding agent's cap to 16,384 tokens"

The proposal lowers the output cap (the per-turn limit on tokens the model writes) from 64,000 to 16,384 for an agent loop on Claude Fable 5.2. It cites Anthropic's measurements, so I checked each claim against them.

**"Attempts get much cheaper."** This is accurate. On Anthropic's internal repository tasks, Fable 5.2 cost $6 USD per attempt at 16,384 and $19 USD at 64,000, at list prices. Claude Opus 5.5 moved from $3 to $4 USD (list prices), and Claude Fable 5.1 from $8 to $13 USD (as a customer is billed, with a 5-minute prompt cache).

**"Quality should hold."** The data says otherwise for this model. Fable 5.2 at `high`, its Messages API default, solved about 20% of tasks at 16,384 (19.5% and 21.1%), against 77.4% at 64,000 and 78.2% at 128,000 in single runs. Dividing the rounded costs by the solve rates gives roughly $30 USD per solved task at the low cap and roughly $25 USD at 64,000.

**"Long turns barely exist."** With a 128,000-token cap, 303 of 17,750 Fable 5.2 turns (1.7%) passed 16,384 tokens and 7 passed 64,000. The share over 16,384 was 0.56% for Opus 5.5 and 0.46% for Fable 5.1, so Fable 5.2 was the most exposed of the three.

**"SWE-bench Pro showed no drop."** That result belongs to Claude Fable 5.1 at its default effort, which solved 94 of 100 subset problems at both caps, one run each, on August 26, 2026. It is a different model on different tasks.

**Requested change:** keep 64,000 until the team has run both caps on its own tasks.